The finance manager of a 30-person agency must justify a line item for AI subscriptions and wants a comparable company's numbers. Section, an AI workforce transformation company, shared its own in Anthropic's case study. It reported spending about $20K per year on AI accounts for its 25-person team, a total that includes Claude. With half the team already getting a 10% productivity gain, Section estimated it was saving $150-200K a year, which it equated to 1-2 headcount. The finance manager should note two limits when citing this: the savings figure is Section's own estimate, and the $20K covers its AI accounts overall rather than Claude alone.